**How do I hand my VNC wrapper to a TypeScript driver class without losing the SDK's own options like `confirm`?**

Take the wrapper as one constructor argument and forward the options to `super`. The base class in the Anthropic TypeScript SDK is `BetaAbstractComputerToolset20260801`, which is in beta:

```typescript
class MyDesktop extends BetaAbstractComputerToolset20260801 {
  constructor(
    private display: Display,
    options: BetaComputerToolsetOptions = {}
  ) {
    super(options);
  }
}
```

`Display` is your own type for the object that operates the desktop. Both `BetaAbstractComputerToolset20260801` and `BetaComputerToolsetOptions` are imported from `@anthropic-ai/sdk/helpers/beta/toolsets`. Add one method for each tool you support, and reach the wrapper as `this.display`. Once constructed, the instance needs no adapter: pass it to `client.beta.messages.toolRunner` directly, as `tools: [desktop]`.